Your authorization server becomes a tunnel destination once the proxy has an entry pointing to it. In a Claude Platform MCP tunnel (research preview), that matters when a source-IP allowlist would block Anthropic's backend OAuth calls. Keep `mcp: http://your-mcp-server:8080` and add `auth: http://your-auth-server:8080` beside it, then restart the proxy through `helm upgrade` or `docker compose restart mcp-proxy`. Both entries belong in the proxy's `routes` map.